**What goes in `cma-values.yaml` so my sandboxes use the egress gateway? I run self-hosted Claude Managed Agents on Kubernetes, and the server side is already on.**

Change `egress.mode` to `gateway` and add a `gateway` block beneath `egress`. The egress gateway is the proxy between your sandboxes and the internet.

```yaml
egress:
  mode: gateway
  gateway:
    serviceIP: 34.118.224.53
    serverService: cma-server
    serverEgressService: cma-server-egress
    apiServerCIDRs:
      - 203.0.113.10/32
```

`serviceIP` is the free IPv4 address from the cluster's Service range that you picked for the gateway. The two Service names come from `kubectl -n cma-server get svc`; a new install calls them `cma-server` and `cma-server-egress`. `apiServerCIDRs` holds the cluster's API endpoint. Both addresses above are examples, so substitute your own. Leave any other `egress` values in the file as they are.